By default, web search and web fetch have no domain restriction in Claude for Foundation Models, a Swift package in beta for iOS 27, macOS 27, visionOS 27 and watchOS 27. An app can replace that default, `.unrestricted`, with a list of domains to allow, written `.allowing([...])`, or a list to block, written `.blocking([...])`. It can also cap usage with the optional `maxUses`, as `.webSearch(maxUses: 5)` does. The allow or block choice goes in the `domains:` filter, which the `.webSearch` and `.webFetch` server-side tools both take.